`actor`, `id`, `created_at`, `organization_id` and `organization_uuid` are fields shared by activities in Anthropic's Compliance API feed (`GET /v1/compliance/activities`), including `tunnel_token_rotated`, `two_step_verification_method_added`, `user_consent_recorded` and `claude_user_role_updated`. The `actor` field is required and takes one of several object kinds, for example `APIActor`, `UserActor` or `UnauthenticatedUserActor`. The strings `id` and `created_at` are optional. Both `organization_id` and `organization_uuid` are optional strings that can also be null.